**Exercise with solution: one very long response from Claude Haiku 5.5**

*Problem.* A publisher sends a 60,000-token outline and wants a single response of about 250,000 tokens. Which API can produce it, what does it cost, and how many words is that?

*Step 1: the API.* The synchronous Messages API caps Claude Haiku 5.5 at 128K output tokens, which is too few. The cap becomes 300K only on the Message Batches API, and only when the request carries this beta header value:

```
output-300k-2026-03-24
```

*Step 2: the price.* The prompt falls in the tier for prompts up to 100,000 tokens, where a million tokens cost $0.10 as input and $0.50 as output. (The same tier charges $0.125 for a 5-minute cache write, $0.20 for a 1-hour cache write and $0.01 for a cache read; this job uses no caching.) Batch API requests get 50% off input and output.

- Input: 0.06 million × $0.05 = $0.003
- Output: 0.25 million × $0.25 = $0.0625
- Total: $0.0655

*Step 3: the word count.* On the current tokenizer, introduced with Claude Opus 4.7, 1M tokens equals roughly 555k words or 2.5M Unicode characters. A quarter of that is about 139k words. Models that predate this tokenizer fit about 750k words in 1M tokens, and using that ratio would overstate the result.

*Follow-up: could another model run the job?* The beta also covers Claude Opus 5.5, Claude Opus 5, Claude Opus 4.8, Claude Opus 4.7, Claude Opus 4.6, Claude Sonnet 5.5, Claude Sonnet 5 and Claude Sonnet 4.6, again on the Message Batches API with the same header.